Unmarked wording inside a `user` message, in a remote session transcript from the Compliance API (Claude Enterprise only), may have been written by neither the user nor Claude. The reverse gap exists too, since some text that was in the message for Claude is absent from the transcript. Both effects come from text that Anthropic's servers add to user messages, which is possible in every remote session regardless of product.